**Q: Curious about the plumbing. When a helper agent in a Claude Managed Agents workflow run finishes, where does its output actually go?**

It goes to the workflow program, the code that the session's agent wrote and the server runs in the background. The session's own agent does not receive those individual results. Orchestration during the run belongs to the program: it determines which agents run next, writes their prompts, and can pass one agent's result on to another agent. For example, results from several agents that read contracts can be handed to one agent that reconciles the findings, without the session's agent stepping in. That agent normally gets a turn to read what the run did once the run ends. Dynamic workflows, the feature behind this, is in beta.